`isLocalDevMcpEnabled` set to `false` changed its effect in Claude Desktop v20.24353.0 (2027-01-05). Under that value, the local MCP (Model Context Protocol) servers of plugins that an administrator requires or installs for all users now started in Code sessions, unless `allowedPluginMcpServers` is set. The release made a second change for organizations with the Enterprise Admin Console: there, `false` no longer stopped Claude in Chrome.